At a bank, a platform engineer maintains three retrieval indexes that feed passages to Claude: one of vendor contracts, one of earnings reports, and one of the bank's internal source code. All three were built with the same all-purpose model, and the engineer wants to know whether specialized vocabulary deserves a specialized one.

These indexes hold embeddings, numeric vectors used to compare texts by meaning. Anthropic supplies no embedding model, but Voyage AI by MongoDB, one provider worth assessing, has domain-specific options that map onto each index. Contracts are a legal task, so `voyage-law-2` fits. Earnings reports are finance-related, the territory of `voyage-finance-2`. Source code calls for `voyage-code-4`, built for code retrieval and agentic coding.

In Python with the `voyageai` package:

```python
import voyageai

vo = voyageai.Client()
reports = ["Q3 revenue summary", "Annual cash flow notes"]
embds = vo.embed(reports, model="voyage-finance-2", input_type="document").embeddings
```